After an agent finishes a deploy and writes its release note, the transcript of that work is still stored. It remains until you delete it, because Claude Managed Agents sessions are stateful resources. Setting `async_tools` to `{"type": "enabled"}` at session creation turns on the async tools beta, in which the conversation continues during tool calls, and such a session keeps its transcript in the same way.